**Interview question: "How would you prove that an agent is losing Claude's earlier reasoning?"**

The candidate is told that the agent uses the Messages API on Claude Fable 5.2, trims old turns, and has clean logs.

**A weak answer** treats clean logs as evidence. Preserved thinking binds each `thinking` block to the conversation before it, and drops are silent unless the request sends the `thinking-binding-controls-2026-08-01` beta header. Without it the response has no `input_transformations` field. With it, `[]` is what shows that nothing was dropped and nothing failed.

**A strong answer** starts on the client. It runs `prefix_diff.py`, a script that compares consecutive requests, because that method reads only what the harness sent and is independent of the response format. It then confirms through the API, ranking `input_transformations` first, the unpublished diagnosis header second and the `error`-mode 400 text third.

**Follow-up: what happens with `prefix_mismatch_behavior` set to `"error"`?** The API rejects the request before producing any output:

```text
messages.7.content.0: Invalid `signature` in `thinking` block. The block is bound to a different conversation. Remove the block, or set `thinking.block_binding.prefix_mismatch_behavior` to "drop_block". Content that preceded this block when it was created is missing from this request, starting at `messages.2`.
```

A good candidate notes that resending the identical body gives the identical failure, and that the message itself names the two ways forward.

**Follow-up: the client library exposes no headers.** The 400 text carries the same diagnosis. Its last sentence usually names the first changed path, here `messages.2`, but it varies with the kind of edit and is sometimes missing.